A data engineer at a freight broker, Tomás, is sizing an overnight job that will run through the Message Batches API. He reads his workspace's limits with the `anthropic_workspace_rate_limits` data source of the Anthropic Terraform provider (public beta) and finds nothing listed for batches. Does that mean the workspace has no ceiling?

Not necessarily. By default the data source lists only limiter types that have a workspace-level override. Limits inherited from the organization appear only when `include_inherited` is `true`:

```hcl
data "anthropic_workspace_rate_limits" "overnight" {
  workspace_id      = var.workspace_id
  group_type        = "batch"
  include_inherited = true
}
```

Inherited entries are marked by `items.limits.source.organization`, a read-only attribute that is always `organization`. It tells Tomás that no workspace-level override is stored for that limiter, so the organization's value is the one in force. For those entries, `value` equals `org_limit`, the organization-level figure for the same limiter type.